Twelve Zoom calendar APIs retrieve data: two for events (get, list), one for a recurring event's instances, one for a specified calendar, two for the user's own calendarList, two for ACL (access control list) rules, two for the authenticated user's calendar settings, one for calendar and event color definitions, and one freebusy query across a set of calendars. The Zoom plugin in anthropics/knowledge-work-plugins lists all twelve under each of two classic OAuth scopes, `calendar:read` and `calendar:read:admin`.